**No Analytics tab in my tenant admin portal (Claude for Government). Now what? And what will it show once I have it?**

If the **Analytics** tab doesn't appear in the Claude for Government tenant admin portal, contact your Anthropic representative. The page is in beta.

Once you can open it, the page loads the last 30 days. Those 30 days are only the starting view: to look at other days, set **First day** and **Last day**, then click **Apply**.